Among the tools of Qonto MCP, the connection that the Qonto plugin in the Claude marketplace uses to bring a business account into Claude, the ones for invoices and credit notes include:

```
create_client_invoice
get_client_invoice
change_client_invoice_status
delete_client_invoice
change_supplier_invoice_status
create_credit_note
get_credit_note
```

Four of these seven tools relate to client invoices, one relates to supplier invoices, and two relate to credit notes.